# Console steps for larger or smaller Full content spans

Keeping long Claude API prompts whole at a destination, or shrinking spans so that a proxy accepts them, takes two steps in the Claude Console while you add the OpenTelemetry destination.

1. Choose **Full content** for **Span content**, so that spans include prompts and responses.
2. In the **Traces** section, go to **Advanced** and set the limit you want.

The field for that limit is labeled **Maximum content size in MB**.